Whether a bulk job such as generating product descriptions can be queued for asynchronous processing depends on where Claude is being called. It can be queued directly on the Claude API, on Claude Platform on AWS, and on Claude Models on Google Cloud (Anthropic managed). In all three places, Messages API requests to any Claude model may be sent together through the Message Batches API, which carries stable status on each platform.